A short Discord reply that fits its context and avoids unwanted pings is the aim of one skill that Automations.app developed for use with Discord. The same skill also covers thread starters, Q&A prompts and topic redirects, keeping the drafts concise and preserving context. In the Claude marketplace plugin Discord Messages Skills by Automations.app, it is named `discord-channel-thread-replies`.